**Q: I assumed the privacy-legal plugin's pia-generation skill just follows the regulators' triggers and drops everything into one standard template. Isn't that how it works?**

No. The pia-generation skill in Anthropic's claude-for-legal repository notes that a team's own trigger for a Privacy Impact Assessment (PIA) may not match the regulatory triggers for a DPIA (data protection impact assessment). Some teams do a PIA for everything, and others only for high-risk processing.

On format, the skill tells Claude to use the structure of the seed PIA whenever that structure is in the plugin's config CLAUDE.md. The seed PIA is the sample assessment the team supplied during the cold-start interview. The stated aim is that a new PIA looks like the other PIAs the team produces, not like a generic one.